Dana runs IT for a logistics firm and is drafting a Monday email to 400 colleagues. Anthropic has just finished moving the company's Claude Enterprise organization from Standard and Premium seats to the single usage-based Claude Enterprise seat, and she wonders whether she needs to ask anyone to do anything or can simply say "all done."

Her email needs one instruction: log out of Claude and log back in. That step applies to every employee in the organization once the migration is complete, with no exemption by role. The Primary Owner, the Owners and ordinary Users all do it, so Dana should send the message to the whole organization, including herself and the other admins. The timing matters too. The logout and login belong after Anthropic has finished the conversion, since users may not be able to access Claude while the migration is in progress.